A chess club volunteer, Arjun, renders the live board on a server and wants those images to appear as his bot's video during club calls.

The Zoom Video SDK for Linux accepts injected video from a class implementing `IZoomVideoSDKVideoSource`. In the Zoom plugin's Linux guide in anthropics/knowledge-work-plugins, `onInitialize` stores a sender object, and frames go out through `sendVideoFrame`:

```cpp
class MyVideoSource : public IZoomVideoSDKVideoSource {
public:
    virtual void onInitialize(IZoomVideoSDKVideoSender* sender,
                             IVideoSDKVector<VideoSourceCapability>* caps,
                             VideoSourceCapability& suggest) override {
        video_sender_ = sender;
    }
    virtual void onStartSend() override {
        // Start sending video frames
    }
    virtual void onStopSend() override {}
    virtual void onPropertyChange(...) override {}

    void SendFrame(char* y, char* u, char* v, int w, int h, int rotation) {
        if (video_sender_) {
            video_sender_->sendVideoFrame(y, u, v, w, h, 0, rotation);
        }
    }
private:
    IZoomVideoSDKVideoSender* video_sender_ = nullptr;
};

// Set before joining
session_context.externalVideoSource = new MyVideoSource();
```

Arjun passes each board image as Y, U and V buffers with a width, height and rotation. He assigns the object to `session_context.externalVideoSource` before joining the session.